**Local transcript files in Claude Code**

Local transcript files are where Claude Code saves sessions, the saved conversations tied to a project directory. Saving happens continuously as you work. As a result, a session is still available after you exit Claude Code, and also after you run `/clear`. To return to the most recent one in the current directory, run:

```bash
claude --continue
```